So that developers keep control over their codebase, a permission request comes by default before any file is modified, and each edit is local, permissioned and reversible. The proposed fixes are targeted and follow the project's coding style, conventions and architectural decisions. Anthropic attributes this behavior to Claude Code, its agentic command line tool, in the article "Fix software bugs faster with Claude," dated October 28, 2025.